During live sports broadcasts, a newsroom tool drafts match recaps that editors must publish minutes after the final whistle. The drafts from Claude Fable 5.2 (`claude-fable-5-2`) are what the editors want, but watching the text arrive eats into their deadline. The developer is reluctant to change models just to gain speed.

Fast mode suits this trade. It delivers faster output from Claude Fable 5.2 itself, and it applies to Messages API requests. The cost is premium pricing; for reference, the model's base rates are $8 per million input tokens and $40 per million output tokens.

Because speed costs extra, the developer can use fast mode on the Messages API calls that produce deadline recaps and leave unhurried jobs, such as weekly season summaries, at standard pricing.